**Q: I'm new to this and wiring up a request for project document metadata in the Claude compliance API. Which headers does it take? I assumed `x-api-key` was mandatory.**

The endpoint `GET /v1/compliance/apps/projects/documents/{document_id}/metadata` has two defined headers. `anthropic-version` is a string and is not marked optional. `x-api-key` is also a string, but it is optional here, so your assumption doesn't hold for this call. A request can carry the compliance API key as a Bearer token in an `Authorization` header, alongside the version header:

```bash
curl https://api.anthropic.com/v1/compliance/apps/projects/documents/$DOCUMENT_ID/metadata \
    -H 'anthropic-version: 2026-10-21' \
    -H "Authorization: Bearer $ANTHROPIC_COMPLIANCE_API_KEY"
```

That example sends no `x-api-key` header at all.